Transcribing meetings with a bot, building a custom recording pipeline, running AI/ML processing such as sentiment analysis or summarization, and archiving media can all draw on unprocessed audio and video frames taken directly from the Zoom SDK. That form of capture is called raw recording. These four applications are the common use cases named by the Raw Recording guide of the Zoom plugin in the anthropics/knowledge-work-plugins repository on GitHub.